**Troubleshooting: 400 error when replaying thinking blocks to Claude Fable 5.2**

*Symptom.* A multi-turn application on the Claude API sends earlier `thinking` blocks back to Claude Fable 5.2, and partway through a conversation requests begin failing with a 400.

*Likely cause.* Claude Fable 5.2 has preserved thinking: every thinking block carries a `signature` tied to the `system` prompt, the `tools` and the messages that came before it. If any of those differ when the block is replayed and the API enforces the check, a 400 is the default outcome. The same stale block fails again on every later request that includes it.

*Where to look.* Begin with direct edits such as truncated history, a re-rendered system prompt or a tool list that grew. If your own code shows none, look outside it, since an indirect change breaks the match just as surely:

- a URL in an earlier turn that now serves different bytes
- an MCP server whose tool list is unpinned and came back different
- a proxy that modifies requests in transit

*A tempting shortcut.* You can opt in to `drop_block`, which makes the API drop mismatched blocks so that the request goes through. The errors stop, but the edit is still there. A failure you could see has become reasoning that disappears without notice, and the Claude Fable 5.2 migration guide describes the setting as a stopgap. It can also cost more: you pay nothing for the dropped blocks, but Claude Fable 5.2 has to work out again what it can no longer read, and output tokens can rise as a result.

*Resolution.* Identify the edit and remove it or replace it with an append-only form.